**Am I right that Windsor.ai for Shopping Feeds isn't only about paid ads, and can also look at site traffic and unpaid Google search?**

That's right, and two skills in the Windsor.ai for Shopping Feeds plugin for Claude do this. The `google-analytics-4` skill analyzes Google Analytics 4 (GA4) data for a website or app: sessions, users, new users, engagement and conversions/key events. Organic Google Search performance is the job of `google-search-console`, which analyzes a site's Google Search Console data, such as clicks, impressions, CTR (click-through rate) and average position. Both skills get their data through Windsor.ai.